**The `429` `billing_error` from Claude apps gateway spend limits**

A `429` with error type `billing_error` is what a Claude apps gateway returns on `/v1/messages` when a developer is over any spend cap. The response includes the header `x-should-retry: false` and a `retry-after` header with the seconds until the cap's period ends; gateway servers before v2.1.225 sent no `retry-after`. Requests keep failing until an admin raises the cap or, when the cap is above $0, until it resets. A reset does not lift a `"0"` cap.